**Q: My MCP server is pure Python, so I assumed Python is all I need for the inspector. A teammate says I have to install Node too. Is that right?**

Your teammate is correct. The MCP Inspector ships with the Python MCP SDK and is started from your Python project with `mcp dev mcp_server.py`, but it needs Node.js 22.19 or later as well. Having some version of Node on the machine isn't enough if that version is older than 22.19.

So there are two things to sort out before launching the browser-based inspector for your Model Context Protocol server: an activated Python environment (the project's README has the activation command) and a Node.js install at version 22.19 or newer.